An operations manager wants her team's Claude plugin to refer to the company's real tools and terms instead of generic ones, and she wonders where Claude gets guidance on what to search for. Anthropic's knowledge-work-plugins repository on GitHub has a file for this. The cowork-plugin-management plugin contains the cowork-plugin-customizer skill, and that skill has a reference file titled "Knowledge MCP Search Strategies":

```
cowork-plugin-management/skills/cowork-plugin-customizer/references/search-strategies.md
```

The file describes its contents as "Query patterns for gathering organizational context during plugin customization." Its entries give search terms and clues to look for, such as searching "Salesforce" OR "HubSpot" and looking for deal mentions to identify a CRM. The searches are meant for knowledge MCPs, the connections Claude uses to discover a company's context automatically. The repository's plugins are built for Claude Cowork and are also compatible with Claude Code.